**Q: I built a Zoom app and now my boss wants everyone at the company to have it. Does the Zoom plugin for Claude have anything on that?**

Yes. The Zoom plugin is a Claude plugin for planning, building and debugging Zoom integrations, kept under `partner-built/zoom-plugin` in Anthropic's `knowledge-work-plugins` GitHub repository. It includes a use-case guide titled "Enterprise App Deployment (Account-Wide Install / Approval)", at `skills/general/use-cases/enterprise-app-deployment.md`.

The guide is organized around questions that come up frequently in forums: "How do I deploy an app to an entire company?", "How do I allow other users to use my app?" and "Why can only the admin use it?" It names the skills to use, the points to settle first, and common fixes.